An alert saying that a risk was accepted is misleading if the attestation actually just ended on its own. This can happen in Security posture because an automatic change, for example a `lapsed` attestation, retains the `status` it had. A rule over Compliance API Activity Feed activities that tests only for `accepted_risk`, or only for `control_failed`, therefore picks up automatic changes along with people's attestations. Anthropic's sample rules prevent this with one added condition:

```sql
AND actor.type != "system_actor"
```